Thirty lines of a bootstrap file in a parcel-locker management system do nothing but hunt for a Claude credential: one variable on the build server, another in a container, and a fallback for laptops. The maintainer wonders whether the SDK could do this itself.

It can. The Anthropic PHP SDK client, the entry point for Claude Managed Agents through `$client->beta`, resolves credentials from the environment when it is built with no arguments:

```php
use Anthropic\Client;

$client = new Client();
```

Three sources are recognized: the `ANTHROPIC_API_KEY` environment variable, the `ANTHROPIC_AUTH_TOKEN` environment variable, or a profile created by running the CLI command `ant auth login`. The build server can set the first, the container the second, and developers can sign in with the third, all with identical PHP code. The form `new Client(apiKey: 'your-api-key')` is kept for cases where a specific key must be injected.